An IT administrator at a furniture retailer gets a forwarded message saying Anthropic now keeps prompts for its newest models, and his manager asks which settings need changing.

The message refers to Anthropic's retention policy for covered models (Mythos-class models and similarly capable future models that Anthropic designates), effective June 9, 2026, which retains their prompts and outputs for 30 days. To answer his manager, he checks whether the company uses zero data retention (ZDR). The change applies only to organizations that have set up ZDR workspaces in Claude Console, use Claude Code with ZDR in Claude Enterprise, or access Claude with ZDR through AWS Bedrock, Google Cloud Agent Platform, or Microsoft Foundry. The retailer fits none of these three cases, so nothing changes for it and he has nothing to configure.